A Claude Managed Agents job that ends in a spreadsheet, a document, a slide deck or a PDF has a matching prebuilt skill: `xlsx`, `docx`, `pptx` or `pdf`, respectively. For a skill that is not prebuilt, the agent config points to a custom skill through its `skill_id`. One session, meaning one run of the agent, can carry up to 500 skills, counting both kinds.